A freelance engineer looks after employee-only Claude assistants for two clients: a furniture maker on Claude Platform and a textile mill on Claude Platform on AWS. Both have Legacy zero data retention (Legacy ZDR), both were approved after applying for Enterprise Frontier Safeguards (EFS, in beta), and she wants one checklist for moving them to newer models.

Each client needs the data retention exemption, which lets supported Covered Models (models that require data retention) run under existing Legacy ZDR. It goes to eligible organizations set to internal use, and that setting is made differently:

- **Claude Platform:** mark the organization **Internal use** in the setup prompts of the Verification Portal, Anthropic's site for applying to programs.
- **Claude Platform on AWS, or Claude Models on Google Cloud (Anthropic managed):** the portal never asks, so have the account team or support set it.

Organizations with HIPAA readiness turned on aren't covered.